**Where do I look up a Claude workspace's ID? List Workspaces doesn't show my default one.**

There are two places to find it. In the Claude Console, open the Workspaces page at `platform.claude.com/settings/workspaces` and read the **ID** column. That page lists the default workspace alongside the others.

From code, call List Workspaces in the Admin API, which requires Admin API credentials. It leaves out the default workspace unless you pass `include_default=true`, which explains the gap you're seeing. The default workspace does have an ID like any other, with the `wrkspc_` prefix. A workspace ID looks like `wrkspc_01JwQvzr7rXLA5AGx3HKfFUJ`.